`managedMcpServers`, the Claude Desktop key for managed MCP servers, got stricter schema validation in v5.11492.0 (2026-11-12). The published bootstrap schemas, which describe remotely served configuration, began requiring either `command` or `platformOverrides` on a local entry, meaning one of the `stdio` kind. The check was shallow: the schemas did not look inside `platformOverrides`. An entry could therefore pass the schema and still be dropped by the app.